A pharmacy-software vendor refreshes an office screen of staff learning progress, and rereading every record each morning feels wasteful.

The Admin API can return the Claude Academy enrollments (members' course records) that changed since a given time. Pass the largest `updated_at` read so far; it is `UpdatedAt` in C# and Go, `updatedAt()` in Java and `updatedAt` in PHP. In Python:

```python
import anthropic

client = anthropic.Anthropic()

last_updated_at = "2026-10-08T18:04:10.250000Z"

enrollments = client.organization.academy.enrollments.list(
    updated_at_gte=last_updated_at,
    order_by="updated_at",
    order="asc",
    limit=1000,
)
```

The filter has limits. Unchanged enrollments can come back too. Enrollments that leave the list, for example when a member leaves the organization or deletes their Claude Academy data, go unreported. An enrollment might be missed when its member rejoins, or when an email address or course title changes. Only Claude Enterprise organizations without HIPAA readiness enabled can call it, using a `read:academy` key.